Re-sent summarized messages are a silent mistake in Claude API on-demand compaction (beta `compact-2026-09-04`). When messages that the `compaction` block already summarizes appear again behind it, the request can succeed with no error. The model then reads the same material in two versions, the summary followed by the verbatim text. On a model with preserved thinking, the thinking within those messages and after them also becomes invalid. Removing them is the client's job.